### Where does the conversation come from after a streaming failure?

When a streaming agent built on the Claude API's Python tool runner (beta) hits a `ValueError` from unparseable tool input, a replacement runner needs the turns completed so far. Those turns have to come from a list that the application built itself, one turn at a time, during iteration. The technique is called mirroring the history. It must begin before any failure occurs, since the Python runner offers no `params` read from which to recover the messages afterward.